# Muting PR Steward

PR Steward, the agent that works on GitHub pull requests you open, normally narrates its work in comments. Muting reduces that narration and leaves the work running. A muted PR Steward skips most comments that only report progress, such as its first comment and the one it posts after the pull request merges. It continues to reply in review threads, to answer questions, and to comment when something needs your attention.

There are two scopes, and they are undone in different places.

The narrow scope is a single pull request. Someone with write access to the repository posts a top-level comment whose entire text is this:

```text
@claude steward mute
```

PR Steward responds by adding the `claude-pr-steward-muted` label, and adding that label by hand has the same effect. Commenting `@claude steward unmute` or removing the label ends the mute.

The wide scope covers every pull request that you open. It is the **Mute Steward's progress comments** switch, found under **PR Steward** in **Settings > Code** on claude.ai. The switch doesn't appear while the **Off** option is selected, so select another option to reveal it. A mute set through this switch outlasts the unmute comment: after you post `@claude steward unmute`, PR Steward stays muted.

Timing differs as well. The switch is one of your personal settings, and PR Steward reads those when it starts on a pull request, so changes to them affect later starts. The mute from the switch therefore takes hold the next time PR Steward starts on a pull request.